**Our federated gateway works fine when we ask Claude in a Slack channel, but nothing happens when I DM Claude directly. Did we misconfigure something?**

Probably not. Claude Tag's federated connections work in Slack channels, where Claude acts under your organization's agent identity. That agent identity is what the short-lived signed token proves to your gateway, cloud role, or authorization server.

A one-to-one direct message from a member who has connected a Claude account is different: it runs under that individual's own account, and federated connections don't work there. If you've connected your Claude account, that explains what you're seeing. Make the request in a Slack channel where the connection applies.